A data journalist's agent crunches election spreadsheets by writing scripts and running them. With the Claude Agent SDK, those built-in tools operate inside his own process and touch his laptop's filesystem, leaving scratch files all over his project folder.

Claude Managed Agents (beta) offers the same tools in a different place. Adding the agent toolset to the agent definition makes them run in the session sandbox, which handles code execution, file operations and bash, and they work against `/workspace` rather than his disk. In Python:

```python
agent = client.beta.agents.create(
    name="spreadsheet-analyst",
    model="claude-opus-5-6",
    tools=[{"type": "agent_toolset_20260401"}],
)
```

Because the tools now act on the sandbox, his local spreadsheets have to be uploaded or mounted as session resources before the agent can read them.